**I've been comparing a few finance plugins for Claude, and my notes say Invesco for Advisors comes with just two tools, both about models. Did I get that right?**

Not quite, because your notes miss one. The Invesco for Advisors plugin in the Claude marketplace provides three tools, listed under these exact names:

```
get_model_positions
get_models
get_referral_script
```

The two you remember are probably `get_model_positions` and `get_models`, which both have "model" in the name. The third is `get_referral_script`. All three names begin with `get_`, and those three make up the whole tool list on the plugin's marketplace page.